**The Agent SDK `cwd` option and untrusted directories**

The `cwd` option in the Agent SDK passes a working directory to a session, for example a repository that a user picked or cloned. The session loads project configuration from that directory with no trust dialog. If the `settingSources` option (`setting_sources` in Python) is omitted, or if it includes `"project"` or `"local"`, the session can run commands from that working directory when it starts.